Each session of a zoo consortium's feeding-schedule agents belongs to one member zoo, and the consortium's signing service wants to issue a different statement per zoo. At present it cannot tell the sessions apart. A self-hosted Claude Managed Agents server that gets short-lived gateway tokens through `inference.credentials.supplier: oauth_exchange` can pass that detail along.

`inference.credentials.assertion.forward_metadata` (`CMA_INFERENCE__CREDENTIALS__ASSERTION__FORWARD_METADATA`) names the session metadata keys whose values the server sends to the assertion callback, the HTTP endpoint that returns a signed assertion. The setting has no default. If the consortium stores a `zoo_id` key in session metadata and names that key in the setting, the callback finds its value under `session.metadata` in the request body.

That value is whatever the API caller wrote. A caller could enter another member's `zoo_id`, so the signing service should check the value against the consortium's own records before it signs.